**The Folders and tasks link**

**Folders and tasks** is a link that appears under some project cards on the **Projects** page in Claude Desktop on third-party (3P). Clicking it opens the project's page, which lists the project's tasks and chats. On a card that has this link, the card itself opens the project's chat. If a card has no such link, clicking the card opens the project's page.